**Issuer trust requests for MCP auto-connect in the activity feed**

For enterprise managed authorization (auto-connect), an administrator can ask an MCP server's authorization server to trust an identity issuer. Acceptance, refusal and an unclear response all produce the same Claude Compliance API activity type. The record has gaps: an attempt that stopped before Claude tried to send the request, such as one the administrator declined on the authorization server's sign-in page, is usually absent, and on rare occasions so is one that progressed further. The type to filter on in `GET /v1/compliance/activities` is `mcp_server_managed_auth_issuer_registered`.